Role assignment gets stricter when self-hosted Claude Managed Agents is upgraded from 0.17.0 or earlier. Release 0.20.0 doesn't start if `default_role`, or a group pattern such as `*`, makes everyone `admin`. Grant `admin` to named groups only, and expect callers with a lower role to see just what they created. Deployments whose issuer is shared with other organizations, such as Google or GitHub Actions, must also limit who gets a role. Without that limit, the server might not start, or strangers might be able to sign in.